Suppose a Model Context Protocol (MCP) 2026-07-28 client declares no capabilities in a request's `_meta` metadata:

```json
"io.modelcontextprotocol/clientCapabilities": {}
```

If handling that request needs a client capability, the server is not allowed to proceed as though the client had it, since depending on undeclared capabilities is a MUST NOT. The server MUST instead fail the request, naming what is absent in `data.requiredCapabilities` and, over HTTP, answering with status `400 Bad Request`. The error code is `-32021`, and its name is `MissingRequiredClientCapabilityError`.